**Q: What does the clinical-trial-protocol skill verify about its research when the intervention is a drug or biologic?**

The drug and biologic checklist in the research step of Anthropic's clinical-trial-protocol skill (healthcare plugin, anthropics/healthcare repository) has nine items:

1. Classification is settled: OTC or Rx, controlled schedule, and NCE (new chemical entity) status.
2. The regulatory pathway is set: NDA, ANDA, 505(b)(2) or BLA.
3. CFR references are documented.
4. The reference drug is identified.
5. The pathway's clinical data requirements are covered.
6. IND requirements and clinical hold risks are covered.
7. ICH guideline requirements are covered: E6 (GCP), E9 (statistics) and E10 (control group).
8. Special population needs, pediatric and geriatric, are covered.
9. Manufacturing/CMC considerations are covered for biologics.